Two identifiers sit side by side in an error report from a furniture-assembly helper built on Claude Platform on AWS. The developer is about to open a support case and cannot tell which one to paste.

The choice depends on who will read it. Every response carries two request IDs in its headers:

- `x-amzn-requestid` is the AWS request ID and the primary one. AWS CloudTrail indexes it. It is the value for investigating a request with AWS tooling and for contacting AWS support.
- `request-id` is the Anthropic request ID and the secondary one. It is the value for contacting Anthropic support.

A case filed with Anthropic gets the `request-id` value, while a CloudTrail search or an AWS case gets `x-amzn-requestid`. A CloudTrail search for an inference call also depends on data event logging being configured, because inference is a Data event that is not logged by default.